# Troubleshooting HTTP 400 errors from the beta Environments API

Three error codes in the Claude platform's beta Environments API share HTTP status 400. The status alone does not distinguish them, so the `error_code` value has to be read.

**`environment_archived`.** The environment is archived, and for that reason it cannot be updated.

**`invalid_config_type_change`.** The value of `config.type` differs from the type stored for the environment. That type is fixed when the environment is created and cannot change afterward. Compare the `config.type` being sent with the environment's stored type.

**`invalid_metadata`.** Something in `metadata` breaks a rule. The possible causes are too many keys, a key that is too long, a value that is too long, or a reserved key. The error message names each problem, so it serves as the list of things to correct.

Every one of these errors carries a `details` object with a type of its own, and that object repeats the `error_code`:

```
error_code: "environment_archived"
  details: BetaEnvironmentArchivedErrorDetails
    error_code: "environment_archived"

error_code: "invalid_config_type_change"
  details: BetaInvalidConfigTypeChangeErrorDetails
    error_code: "invalid_config_type_change"

error_code: "invalid_metadata"
  details: BetaInvalidMetadataErrorDetails
    error_code: "invalid_metadata"
```

The three causes lie in different places: the first in the state of the environment, the second in a property set at creation, and the third in the content of `metadata`.